**Three triggers for a new effort sweep**

A Claude API effort sweep, the comparison of `output_config.effort` levels on a sample of requests, yields a result tied to one workload and one model. It should be run again after any of three events: a migration to another model, a major prompt change, or a shift in the workload. Keeping the sample requests and the outcome check makes those later runs possible.